For a Google Cloud team that wants Claude to work in Spanish or Bengali, the choice of offering depends on which API the application uses. If Messages API calls are enough, either Google Cloud offering lists multilingual support for them. If the design relies on Managed Agents, only one does: Claude Models on Google Cloud (Anthropic managed). Its counterpart, Claude Models on Google Cloud (Google managed), shows the Messages API alone.